**`claude-sonnet-5`, `claude-opus-5`, `claude-fable-5-1` and `claude-mythos-5-1` in the C# SDK**

`claude-sonnet-5` was the first of these four models to be supported by the Anthropic C# SDK, arriving in version 12.33.0 on 2026-06-30. `claude-opus-5` followed in version 12.39.0 on 2026-07-24. The remaining two, `claude-fable-5-1` and `claude-mythos-5-1`, were added together in version 12.45.0, which was released on 2026-09-01.